A configuration file for a bicycle-shop support agent maps each Claude model to its own static system prompt and tool set. Nothing is generated at runtime, so the team expects preserved thinking to be unaffected when chats move between models.

Static per model is not the same as static per conversation. Each thinking block's signature records the conversation it was produced in, and the prefix check compares what precedes a replayed block with that record. When one model prefix-checks blocks written by another, the second model's different `system` or `tools` reads as an edit, reported under patterns such as `system_rerendered`, `tool_set_changed` or `tool_schema_changed`.

The fix is to send identical `system` and `tools` to both models wherever one checks the other's blocks, replacing the per-route entries in the configuration with one shared prompt and tool list.